Some actions in a Claude Code session need to happen every time, without depending on whether the language model decides to perform them. The feature that provides this guarantee is the hook. You write a shell command, attach it to a particular point in Claude Code's lifecycle, and Claude Code runs the command when that point is reached. This is why hooks are described as deterministic: the outcome is not left to the LLM's choice.